A supplier tells an accounts payable clerk at a furniture workshop that one of its bills is unpaid. The clerk needs to find that bill among many records and would prefer not to page through lists by hand.

NumbersGame MCP, available in the Claude marketplace, gives Claude search over QuickBooks Online and Xero books. Its listing names nine kinds of record that can be searched: invoices, bills, journal entries, purchases, deposits, customers, vendors, items and accounts. The search works "by any field the ledger will filter on," so the limit comes from the accounting system: a field is usable when the ledger itself accepts it as a filter. The clerk can ask Claude to find the supplier among the vendors and then to search the bills, narrowing the results by whichever fields the workshop's ledger supports.